**Q: I set `"mode": "mask"` on my token in Claude Code and now the CLI tool inside the sandbox can't log in. Isn't masking supposed to swap the real value back automatically?**

It does, but only through the sandbox proxy, the component that sandboxed commands' outbound traffic passes through. A `mask` entry in `sandbox.credentials.envVars` gives the command a placeholder value, and the substitution needs `sandbox.network.tlsTerminate` to be set:

```json
{
  "sandbox": {
    "network": {
      "tlsTerminate": {},
      "allowedDomains": ["api.github.com"]
    }
  }
}
```

If you're working against a test network that uses plain HTTP, set `sandbox.credentials.allowPlaintextInject` instead. Keep that one off outside trusted test networks, because plain HTTP sends the credential in cleartext to an upstream whose identity is unverified.